Can customers registered in an organization on Claude Platform on AWS be used for Foundry requests as well? That option is named only for Amazon Bedrock and Vertex AI. For Microsoft Foundry, the place to register end customers is a Claude API organization, to which the organization holding the Foundry resource is then linked before any ID is sent. Even then, attribution on Foundry covers only deployments hosted on Anthropic. The registrations in question are user profiles, created through `/v1/user_profiles` and identified by `uprof_` IDs.